**Q: Is it true the single agent loop kit asks just one question at the check-in after the baseline?**

That's correct. The Need part of the check-in that ends Step 1: Baseline in anthropics/single-agent-loop-kit is a single question, and its wording depends on whether the eval has coverage gaps, meaning chains of agents or types of break that no task would notice.

Without gaps, the question is: "Make that change, on this eval? yes / the eval is missing something".

With gaps, it is: "Add these tasks first? add / go ahead without".

Either version leaves the decision with the person. You can object that the eval is incomplete when no gaps were found, and you can choose to proceed without the proposed tasks when some were.